`APIException`, in the `Anthropic\Core\Exceptions` namespace, is the base of what the Anthropic PHP SDK throws in two situations: when it can't connect to the Claude API, and when the API returns an error response with a 4xx or 5xx status. The thrown object is a subclass of it, so one `catch` covers both situations.

```php
use Anthropic\Core\Exceptions\APIException;
use Anthropic\Messages\Model;

try {
    $message = $client->messages->create(
        maxTokens: 1024,
        messages: [['role' => 'user', 'content' => 'Hello, Claude']],
        model: Model::CLAUDE_OPUS_5_6,
    );
} catch (APIException $e) {
    echo get_class($e);
}
```